**Enabled by default** is the Claude Code setting that connects your browser through the Claude in Chrome extension without the `--chrome` flag on every launch. The CLI and the VS Code extension share this single setting, so a change made in one applies to both. In the CLI, run `/chrome` and select the option that turns Chrome on by default. In the VS Code extension, type `/chrome` in the prompt box and turn on the **Enabled by default** switch. Expect higher context usage while it is on, since the browser tools stay loaded.